**How can I see whether my agent's env var secret gets filled into headers or into the request body? This is a vault credential on the Claude API.**

Look at `auth.injection_location` on the returned credential. An `environment_variable` vault credential, part of the Managed Agents beta, has its secret substituted for a placeholder in the agent's outbound requests, and this object reports where that happens through two booleans:

- `body`: whether the placeholder is substituted in the request body.
- `header`: whether the placeholder is substituted in request header values.

A credential that applies to headers and not to bodies shows this:

```json
"injection_location": {
  "body": false,
  "header": true
}
```

`injection_location` and its two booleans are optional when you create the credential, whereas the response always includes the object with both values.